**How did tl;dv's CEO describe what changed in the product once Claude was added?**

Raphael Allstadt, co-founder and CEO of the meeting intelligence company tl;dv, described a move from single-meeting follow-up to analysis across meetings. In Anthropic's case study on tl;dv, he said the platform at first made meetings more efficient by automating follow-up resources. Incorporating Claude, he said, let tl;dv synthesize insights across multiple meetings and deliver actionable recommendations, driving tangible business outcomes for its customers. He summed it up this way: "With Claude, our platform evolved from a meeting recap tool to a powerful intelligence engine."